**Asking the user instead of failing an MCP tool call**

Suppose a client calls a tool to resolve an Azure DevOps bug but gives no Resolution, which a custom rule requires. The server doesn't have to fail the call. It can reply with a question for the user: a `message` to display and a `requestedSchema` describing valid answers, both in the `params` of an `elicitation/create` request listed under `inputRequests`. A reply of this kind has the result type `input_required`, introduced in Model Context Protocol SEP-2322 (created 2026-02-03, Final, kept as a historical record). The schema can restrict the answer to four strings:

```json
"resolution": {
  "type": "string",
  "enum": ["Fixed", "Won't Fix", "Duplicate", "By Design"],
  "description": "Resolution type for this bug"
}
```